`marketplace:update:client_secret` is the granular OAuth scope for the Rotate client secret endpoint of the Zoom Marketplace App API, and `marketplace:write:notifications` is the scope for Send app notifications. In `granular-scopes.md`, the scope reference of the Zoom plugin in Anthropic's knowledge-work-plugins repository, each of these two endpoints appears with a single scope, and neither has a form ending in `:admin`.